**Admin API credential: what authenticates a usage read**

An Admin API credential is what the Usage and Cost Analytics API accepts. Two examples are an Admin API key and an OAuth access token that has the `org:admin` scope. In Linked billing, part of the Claude Platform OAuth beta, an app also has an operator service account, which it uses to check a customer's status and to call the unlink endpoint. That account isn't suited to usage reads, because by default its federation rule gives it `workspace:developer` and not `org:admin`.